**Must I paste earlier reasoning into the chat so the summary can use it?**

*I picked up this habit with threshold compaction and custom instructions.*

For on-demand compaction on the Claude API (beta `compact-2026-09-04`), that step is unnecessary. Its summarizer reads the whole conversation, earlier `thinking` blocks included, whether you use the server's prompt or supply your own `instructions`. Your habit traces back to a narrower case: threshold compaction leaves earlier thinking out when custom instructions are set and the model has preserved thinking, meaning that its replayed thinking blocks are checked against the conversation before them. Inserting text only into the compaction request would also break a rule, because that request must carry exactly the `messages` of a request already sent.